**Joining without login and subscribing to video in the Zoom Meeting SDK for Linux**

A bot built on the Zoom Meeting SDK for Linux can enter a meeting without logging in. The Zoom plugin for Claude shows the technique in its Linux guide, in a function named `JoinMeeting()` that includes `meeting_service_interface.h`.

The function begins by creating two services, an `IMeetingService` and an `ISettingService`. It gives the meeting service a listener carrying three callbacks before any join is attempted. It then selects the user type `SDK_UT_WITHOUT_LOGIN`, fills the struct for that type and calls `Join`.

```cpp
CreateMeetingService(&m_pMeetingService);
CreateSettingService(&m_pSettingService);

m_pMeetingService->SetEvent(
    new MeetingServiceEventListener(&onMeetingJoined, &onMeetingEnds, &onInMeeting)
);

JoinParam joinParam;
joinParam.userType = SDK_UT_WITHOUT_LOGIN;

JoinParam4WithoutLogin& params = joinParam.param.withoutloginuserJoin;
params.meetingNumber = std::stoull(meeting_number);
params.userName = "BotUser";
params.psw = meeting_password.c_str();
params.isVideoOff = false;
params.isAudioOff = false;

m_pMeetingService->Join(joinParam);
```

The `psw` field takes the meeting password, and `std::stoull` turns the meeting number from a string into the value that `meetingNumber` receives.

Raw video comes after the join. It needs the headers `rawdata/rawdata_renderer_interface.h` and `rawdata/zoom_rawdata_api.h` and a delegate, a class that implements `IZoomSDKRendererDelegate` by overriding `onRawDataFrameReceived(YUVRawDataI420*)`, `onRawDataStatusChanged` and `onRendererBeDestroyed`. The guide names its delegate `ZoomSDKRenderer` and connects it like this:

```cpp
IZoomSDKRenderer* videoHelper;
ZoomSDKRenderer* videoSource = new ZoomSDKRenderer();

createRenderer(&videoHelper, videoSource);
videoHelper->setRawDataResolution(ZoomSDKResolution_720P);
videoHelper->subscribe(userID, RAW_DATA_TYPE_VIDEO);
```